**Any model-specific gotchas with the thinking mismatch control?**

Two models have one. On Claude Sonnet 5.5 and Claude Haiku 5.5, `block_binding`, the beta object inside `thinking` that holds `prefix_mismatch_behavior`, works only with `thinking: {"type": "adaptive"}`.

If you run either model with another thinking setting and keep turns after Claude API compaction, pick one of two routes. The first is to meet all the conditions for kept thinking: each compaction request runs on a model with preserved thinking, the kept turns directly follow the summarized messages and go back unchanged, and `system` and `tools` stay the same (an unreferenced `defer_loading: true` tool is exempt). The second is to remove the `thinking` and `redacted_thinking` blocks from the kept turns.